A report that is "indistinguishable from JPMorgan/Goldman Sachs research" is the goal that the initiating-coverage skill states for its final deliverable. To reach it, Claude is instructed to spend the whole token budget, complete every section, and never shorten text to save tokens. Placeholder wording such as "Charts would be inserted here...", "See financial model for details..." or "This section would include..." is banned. These rules govern Task 5 (Report Assembly) of the equity research skill in the anthropics/financial-services repository.